**Keeping the answer mechanism out of an activity feed**

Camille's web app shows users each action an agent takes on their project. Since she began requesting schema-shaped JSON, the feed ends with a puzzling extra step. She hid the call by name, yet a line saying `Structured output provided successfully` still appears.

With structured outputs in the Claude Agent SDK, setting `outputFormat` (TypeScript) or `output_format` (Python) makes Claude Code add a `StructuredOutput` tool that the agent calls to return its answer. An application that shows or logs tool calls should skip these, so the mechanism doesn't appear as a step the agent chose. Filtering by name catches only the `tool_use` block, because a `tool_result` block carries no tool name, only the `tool_use_id` of the call it answers. Camille records the `id` of every `StructuredOutput` call she skips, since a query can hold several, and drops each `tool_result` whose `tool_use_id` matches one.